**Firecrawl plugin output formats: markdown only?**

No, markdown is one of five options. The Firecrawl plugin for Claude Code can return its results as markdown, as HTML, as screenshots, as links, or as structured data that matches a custom schema. The structured option lets you define the shape you want and receive extracted data that fits it, while the other four give you the page content as text, the page's HTML, images of the page, or the links found. Markdown is what the `/firecrawl:scrape` command produces when it extracts a single webpage.